**Q: by_wallet mode, TRES ERP rules: what do the inventory conditions look like?**

In the tres-erp-rule-suggestions skill of the TRES Finance plugin, by_wallet is the cost basis mode in which inventory is organized by wallet. The primary condition of an inventory rule is `wallet`. It can optionally be combined with `asset_class`, which is meant for wallets that hold multiple asset types assigned to different accounts. Two patterns are given:

- Wallet + asset inventory: `wallet=0x... + asset_class=Ether → inventory_account=<ETH account>`
- Catch-all per wallet: `wallet=0x... → inventory_account=<default for this wallet>`

The first pattern sends one asset class in one wallet to a particular account. The second points the wallet as a whole to its default inventory account.